Reviewing a colleague's valuation, a corporate development manager notices that the price estimates across different discount rates were produced by nudging one cell up or down. She wants to know whether those numbers can be trusted.

The dcf-model skill in Anthropic's financial-services repository forbids exactly this when Claude builds the sensitivity tables of a discounted cash flow (DCF) model. It flags two patterns as wrong:

```
// WRONG - Linear approximation
B97: =B88*(1+(0.096-0.116))

// WRONG - Division shortcut
B105: =B88/(1+(E48-0.07))
```

Formulas like these only apply a simple math adjustment to an existing cell and never rerun the DCF. Since the relationships between the assumptions and value are not linear, the skill says the results will be inaccurate. The correct approach is a formula in each cell that recalculates the full DCF for that combination of assumptions.